**Memory stores are beta and they're covered by CMEK, so can I take it that betas in general are covered?**

That inference doesn't hold. Memory stores (beta) are encrypted with your customer-managed encryption key (CMEK) because they are named as covered, as are dreams (research preview) and the at-rest data of the MCP connector (beta). Beta and research preview features on Claude Platform that aren't named in Anthropic's CMEK coverage might not be covered, so judge each one individually.

A similar caution applies to behavior changes. Anthropic's list of features that CMEK turns off or changes is not exhaustive. Go through it with your team before you set up CMEK, with your own feature inventory beside it.